**Q: What on earth is `enabled_saffron`? It turned up in a settings event, and I also can't work out when memory and past-chat-search changes get logged.**

A: `enabled_saffron` is the memory setting. You see it in `claude_user_settings_updated` activities, which the Claude Compliance API feed (`GET /v1/compliance/activities`) uses for changes to a user's personal settings. Changes to `enabled_saffron` are recorded only when the setting is saved for one organization, and `past_chat_search_enabled` has the same condition. An `enabled_saffron` entry means the user's own memory setting changed in the organization that the event names. A missing or null value means the user's stored settings don't decide it, so the default applies. The organization's settings can keep memory off regardless of the user's choice.